**n × R in eval noise estimates**

*Saw "noise floor at n × R" in a `/claude-api hillclimb` plan. Meaning?*

Here n is the number of eval cases and R is the number of reps, so n × R is the size of the measurement you currently have. The noise floor is the half-width of a confidence interval on the paired difference, computed at that size. Two details pin it down. First, it is measured on the target metric you chose to move in your Claude app, which may be quality, cost or latency. Second, it comes from the baseline at the rep count the baseline really ran with. The result is set beside the headroom (ceiling minus baseline) and the smallest improvement you would act on, to decide whether the eval can detect a win.